Priya runs a remote server with a recipe-scaling tool, and sometimes the tool needs the cook to pick a unit system. Her workaround is to return an error string and hope the user rephrases.

The Model Context Protocol (MCP) proposal SEP-2322, "Multi Round-Trip Requests" (created 2026-02-03, status Final), gives her a proper reply type, `InputRequiredResult`, which extends `Result` with two optional fields:

```typescript
export interface InputRequiredResult extends Result {
  inputRequests?: InputRequests;
  requestState?: string;
}
```

`inputRequests` is a map, keyed by strings the server chooses, of requests (elicitation, sampling or list roots) that must be completed before the client can retry the original request. `requestState` is a string that the client hands back on that retry. Priya puts her unit question in the first field. The SEP records the design as accepted, and the current MCP specification holds the authoritative requirements.